Nadia runs a small online tutoring company, and her Windows desktop app hosts lessons built on Zoom's Video SDK. She wants the app itself to start and stop saving lessons to the cloud, and she is looking for working C++ to begin from.

Anthropic's knowledge-work-plugins repository on GitHub contains a partner-built Zoom plugin, a Claude plugin for planning, building, and debugging Zoom integrations. Inside it, the file `skills/video-sdk/windows/examples/cloud-recording.md` gives C++ code for controlling cloud recording in sessions, organized around a class called `RecordingManager`. From the repository root, the path is `partner-built/zoom-plugin/skills/video-sdk/windows/examples/cloud-recording.md`.

The example also points to Zoom's own reference. It names `VSDK_CloudRecording` as the official sample, found in Zoom's `videosdk-windows-rawdata-sample` repository at https://github.com/zoom/videosdk-windows-rawdata-sample. Nadia can read the plugin's example first and then compare it with the official sample.